**Q: Our university uses Canvas and just signed up for Claude for Education. Is there a way to connect the two, and is it something I can do myself as an instructor?**

Yes, there is a connection: the Claude LTI. It is an LTI 1.3 integration that links Claude for Education to Canvas LMS, the learning management system made by Instructure. The setup, however, is meant for administrators. The steps are written for Claude for Education administrators and Learning Management System (LMS) administrators, because they involve signing in to Canvas as an admin to create a developer key and signing in to Claude for Education as an admin to enable the Canvas connector. As an instructor, ask your university's administrators about it.